The cash-flow-snapshot skill in Anthropic's Small Business plugin tells Claude to filter QuickBooks accounts receivable (AR) rows before it computes inflows. Only rows that meet this condition are kept:

```
balance_due > 0
```

A connector may not expose the `balance_due` field. For that case the skill gives a fallback: subtract known PayPal/Stripe settlements from the invoice total before including the invoice.